`correlation_id` is an optional field on two activities in the Claude Compliance API feed (GET `/v1/compliance/activities`): `mcp_server_managed_auth_issuer_registered` and `mcp_server_managed_auth_token_exchanged`. Both concern enterprise managed authorization (auto-connect) for MCP servers. The field is an opaque identifier that customers can quote when contacting Anthropic support about the issuer request or the token exchange that the activity records.